**Q: What does the Domain Driven Design plugin in the Claude marketplace say it covers?**

Its listing on claude.com describes the plugin as "Principal Driven Domain Design" and names four things that it offers:

- principal-level domain architecture
- reusable engines
- module gap tracing
- explicit agent handoffs

The plugin's name and its description use different wording. The plugin is titled Domain Driven Design, while the description opens with "Principal Driven Domain Design", which adds the word "Principal" and puts "Driven" before "Domain". These four capabilities are the marketplace listing's own description of the plugin, which is made by Lex from SigmaStudioz.